Noor, a mobile developer, has a script that prints properly when she runs it by hand, yet the bar it should fill in Claude Code stays blank. She has begun adding lines that write to a scratch file to learn what goes wrong.

Claude Code has a debug flag that covers this for status line scripts, the commands configured under `statusLine`:

```bash
claude --debug
```

With that flag, Claude Code logs the script's stderr on every status line invocation. It logs the script's exit code only on the first invocation in a session, so Noor should look at that first run for the code. A non-zero exit code makes the status line go blank.

She has a second way to surface errors: she can ask Claude to read her settings file and execute the `statusLine` command directly.